IL5 compatibility was described by Anthropic on April 2, 2025 as a future step for Claude, one that would enable use with more sensitive Department of Defense workloads. IL refers to DoD Impact Level. Anthropic said that Claude's availability on Google Cloud's Vertex AI at FedRAMP High (Federal Risk and Authorization Management Program) and IL2 laid groundwork toward it.